**How Claude knows about a Skill before reading its instructions**

At startup, Claude learns which Agent Skills (packages of specialized task expertise in the Claude API) it has without taking in their complete instructions. Only a name and a description are loaded per Skill. These two items are the Skill's metadata, the same information a developer receives when listing Skills through the Skills API. For the PowerPoint Skill, `pptx`, this means Claude can discover it while its detailed instructions wait. This stage is called the first level of progressive disclosure.